Every organization on Claude Enterprise gained access to a code vulnerability scanner with proposed fixes on April 30, 2026. Anthropic's announcement summarized the offering in one line: "Scan your code for vulnerabilities and get proposed fixes, now open to every Claude Enterprise organization." The release stage was public beta, and the product in question is Claude Security.